The builder returned by `BatchCreateParams.Request.Params.builder()` mirrors the `MessageCreateParams` builder in the Anthropic Java SDK. Both offer `.model()`, `.maxTokens()`, `.addUserMessage()` and `.addTool()`. The batch version produces the settings for a single request in a Claude Message Batches API batch, as in this request to `claude-opus-5-6` with a 16,000-token maximum:

```java
BatchCreateParams.Request.Params.builder()
    .model("claude-opus-5-6")
    .maxTokens(16000L)
    .addUserMessage("Summarize climate change impacts")
    .build()
```